The Claude Agent SDK changed how Greptile, an AI code review company, spends its engineering time. CEO Daksh Gupta said in Anthropic's case study: "The Agent SDK has allowed us to ship faster with far more cost effectiveness and allows us to focus deeply on building specialized tooling." Rather than maintaining harness infrastructure, the layer that orchestrates an agent, the team invests in better codebase understanding, smarter similarity detection and richer git history analysis.